Self-hosted Claude Managed Agents, where an organization runs the Managed Agents server itself, is available by requesting access. The request goes to your Anthropic account team. That access covers the self-hosted offering in which operations such as pausing and unpausing an agent are sent to your own server.